**No warning appears when uploads go to a remote browser**

Developers get no signal from the Claude SDK when the browser they drive has a separate filesystem, because the SDK cannot detect remoteness. The decision falls to you. In the beta browser toolset for Python and TypeScript, keep `file_upload` disabled for such a browser, with one exception: a driver that brings a `BetaFilePolicy` of its own and validates upload paths on the browser's side. The built-in option does not qualify, since Python's `BetaLocalFilePolicy` and TypeScript's `BetaNodeFilePolicy` inspect only the filesystem of the SDK's process, which is not where the browser reads or writes.